The Problem Ideation Document is the final deliverable of the Intuition Pumps workflow, a structured process for generating research ideas in the scientific-problem-selection skill of Anthropic's Bio-Research plugin. The skill tells Claude to produce it at the end of the workflow and sets its length at 2 pages. Page 1 covers the core idea, and page 2 contains a critical analysis of it.